**Taking stock of plugin marketplaces in Claude Enterprise**

An administrator who wants to see every plugin marketplace in a Claude Enterprise organization, whether the organization owns it or a member keeps it as a personal one, can get them in a single listing, in descending order of `created_at`. Passing `owner_type` as `user` keeps only members' marketplaces, passing `organization` keeps only the organization's, and `source` filters by where the content comes from. A page size between 1 and 1,000 is set with `limit`. This listing comes from the Plugins API's `GET /v1/organizations/plugin_marketplaces`, which requires the `read:plugins` scope on an Enterprise Admin API key.